# Worked example: a refactoring agent built on Claude Code's presets

A team wants a Python Agent SDK agent that works with Claude Code's own tools and system prompt, follows one house rule, reads a shared library, and keeps its edits rewindable.

```python
import asyncio
from claude_agent_sdk import ClaudeSDKClient, ClaudeAgentOptions


async def main():
    options = ClaudeAgentOptions(
        tools={"type": "preset", "preset": "claude_code"},
        system_prompt={
            "type": "preset",
            "preset": "claude_code",
            "append": "Keep public function names unchanged.",
        },
        permission_mode="acceptEdits",
        add_dirs=["../shared-lib"],
        enable_file_checkpointing=True,
    )
    async with ClaudeSDKClient(options=options) as client:
        await client.query("Split the utils module into smaller modules")
        async for message in client.receive_response():
            print(message)


asyncio.run(main())
```

The preset dict appears twice, for two separate purposes. Given to `tools`, it selects Claude Code's default tools; that field also accepts a list of strings and defaults to `None`. Given to `system_prompt`, it selects Claude Code's system prompt, and the optional `"append"` key carries the house rule.

The team could have used three other `system_prompt` forms: a plain string for a custom prompt, `{"type": "custom", "prompt": "..."}` for a custom prompt that can also set `"snapshot"`, or `{"type": "file", "path": "..."}` to load a large prompt from disk.

`permission_mode` sets the permission mode for tool usage. A related field, `permission_prompt_tool_name`, names an MCP tool for permission prompts; this example leaves it at `None`, which is the default for both fields.

The entry in `add_dirs` reaches Claude Code as `--add-dir`. With the `project` setting source, the skills, commands, and subagents in `../shared-lib` load as well.

`enable_file_checkpointing` is `False` unless set, and turning it on tracks file changes for rewinding.